A sales representative calls the help desk from an airport: she left her laptop in a taxi while logged in to Claude. She is still an employee and should stay on the team, but the technician wants her logged out everywhere. The Claude platform's beta organization Users API has an endpoint for exactly this, Sign Out User:

```
POST /v1/organizations/users/{user_id}/sign_out
```

With her user ID in place of `{user_id}`, the call signs her out of Claude everywhere without removing her from the organization. Remove User (`DELETE /v1/organizations/users/{user_id}`) would be the wrong tool, since it takes the member out of the organization. Sign Out User keeps the membership and ends the sign-ins.